The minimum cacheable prompt length on Claude Fable 5.2 is 512 tokens. It is the shortest prompt that can create a prompt cache entry on that model. Claude Opus 4.8 sets the same threshold at 1,024 tokens, so the newer minimum is half the older one. Prompts that fell short on Claude Opus 4.8 can create cache entries on `claude-fable-5-2` without code changes, and prompts near the threshold should be reviewed during migration.